**Why an allowed entry doesn't open the expected site**

When Claude can't open a site in the built-in browser of Claude Desktop on third-party (3P) even though an entry seems to cover it, the matching rules may be the reason. Writing `example.com` covers `www.example.com` as well but no further subdomains. Writing `*.example.org` covers all subdomains while missing `example.org` itself, so both forms are listed together when both are wanted:

```json
["example.org", "*.example.org"]
```

Wildcards placed on a public suffix, like `*.github.io` or `*.co.uk`, have no effect on the allowed list. Such sites must appear by hostname in `builtinBrowserAllowedDomains`.